Code that approves every paused tool call automatically is a pattern to avoid in Claude Managed Agents: a blanket `allow` should never be sent. For a run with no one watching, `deny` is the reply. These pauses for approval can occur under the `auto` permission policy of the `managed-agents-2026-04-01` beta, which an agent sets on its `agent_toolset_20260401` toolset with this field:

```json
"default_config": { "permission_policy": { "type": "auto" } }
```